Last quarter, Henrik slipped a bearer token into a header setting in his MDM profile, and telemetry from Claude Desktop on third-party (3P) reached his OpenTelemetry collector. Now he is entering the same configuration in the Enterprise Admin Console, and the console won't save it.

Both results are expected. When a credential is placed in `otlpHeaders` through an MDM profile, the local configuration file, or an organization's own bootstrap server, the app does send it to the collector. However, the app handles `otlpHeaders` as routing settings and leaves its value unencrypted on the device. The Enterprise Admin Console declines to save a credential it recognizes in that key, such as an `Authorization` header.

Henrik should move the credential out. He can set `otlpHeadersHelper` to the full path of a script that prints the headers as JSON, or set `otlpAuthMode` to `inference-credential` if he operates the collector himself.